Moving an asynchronous job from Claude Sonnet 4.6 to a Sonnet 5 generation model lowers its per-token rates by a third. Batch processing bills Sonnet 4.6 at $1.50 per million input tokens and $7.50 per million output tokens, against $1 and $5 for Claude Sonnet 5, 5.5 and 5.6. The higher pair of Batch API figures is also listed for Claude Sonnet 4, retired except on Claude Models on Google Cloud (Google managed), and for Claude Sonnet 4.5, retired except on Amazon Bedrock (`bedrock-runtime`).